**Q:** I'd like to learn what times of day our Claude API usage peaks. Which granularity suits that, and can one call cover a full week?

**A:** Use `bucket_width=1h`, the granularity intended for examining daily patterns. On the `/v1/organizations/usage_report/messages` endpoint, hourly time buckets have a default limit of 24 and a maximum limit of 168. The default covers one day, and the maximum covers exactly seven days, so a week fits if you raise `limit` to 168. For a longer range, keep requesting with the `next_page` value until `has_more` is `false`.

The endpoint is part of the legacy Usage and Cost API. It supports Claude Console organizations and requires an Admin API credential; new integrations should use the Usage and Cost Analytics API (beta).